**An onboarding walkthrough with a screen missing**

While recording a welcome video for her floor-plan annotation tool, a solo developer scripts every screen that a new architect will meet. Her draft covers the landing page, the Claude button, and the first project. An early viewer says the video skips something that appeared along the way.

Her tool uses Linked billing in Claude Platform OAuth, and the customers of such an app see an approval page. The script needs a scene for it, so that architects expect the page and she can help those who ask about it. The same customers also see spend caps and emails.

She should be ready to record again. Claude Platform OAuth is a Beta Service: prerelease software whose endpoints, parameters, and behavior can change during the beta. It might not be suitable for production use.